**Q: Which file formats can I get my references out in with Scholar Sidekick? I write in LaTeX and my co-author uses EndNote.**

Both of you are covered. Scholar Sidekick, an MCP plugin in the Claude marketplace, exports references in nine formats through its `exportCitation` tool:

1. BibTeX
2. RIS
3. CSL JSON
4. EndNote XML
5. EndNote Refer
6. RefWorks
7. MEDLINE
8. Zotero RDF
9. CSV

EndNote accounts for two of the nine, because the plugin offers both XML and Refer. The export tool accepts a single identifier or a batch separated by commas or newlines, so the same set of references can be exported once as BibTeX and again in an EndNote format.